An operations director receives two estimating models from a trial: a plain milled block built from a drawing, and a bent enclosure with threaded holes. She asks how far each can be relied on.

In the CAD adapter of the Claude for Manufacturing plugin, only prismatic features built from a drawing are verified, using the create-from-scratch calls of `rfq-to-quote` step 7. The block falls in that group. Anything else, including threads, lofts and sheet metal, is unverified, and the adapter tells Claude to build it if it works and say that it was not verified. The enclosure should therefore arrive with that statement. Path A, which builds from text specs, uses the same calls with dimensions read from text rather than from a drawing, and it has not been run.